Projects, decisions, follow-ups and meeting notes can be held in a plain-file workspace, with optional live reads of mail, chat, calendar, tracker and similar tools added on top. The Claude marketplace listing for the Unpaid Intern plugin calls this arrangement "a portable second brain for knowledge work," and the included component that runs it is named `unpaid-intern`.